Hannah, a business journalist, runs an extraction script over a company's quarterly PDF and finds the part about why sales changed nearly empty. She suspects that the script broke.

The same result appears in the Claude Cookbook recipe "Using Haiku as a sub-agent", which makes one Claude Haiku 5.5 call per PDF (a sub-agent) through the Claude API in Python. In its sample output, the sub-agent for Apple's Q4 FY23 PDF wrote "Not reported in this document" under the heading Key Contributors to Changes in Net Sales. It supplied no explanations, because the pages held only condensed consolidated financial statements: the Statement of Operations, the Balance Sheet and Cash Flows. The sales tables in the same report were filled in. When Hannah sees such a line, she should check what her PDF contains before debugging her code.